**Q: How can I tell where the language in a policy-starter draft came from? And what happens if Claude couldn't search the web?**

The policy-starter skill, in the ai-governance-legal plugin of Anthropic's claude-for-legal repository, tells Claude to record every model policy or piece of guidance that the draft AI usage policy uses in a "Sources" block at the top of the output. Each entry gives the name, the URL, the date accessed and what the draft took from it. When a web search can't be run, the reviewer note that accompanies the draft must say so in these words: "Could not run web search — draft sourced from training knowledge alone, verify against current versions of the cited sources before adopting."